`VERTEX_REGION_CLAUDE_5_5_OPUS`, `VERTEX_REGION_CLAUDE_5_5_SONNET`, `VERTEX_REGION_CLAUDE_HAIKU_5_5`, and `VERTEX_REGION_CLAUDE_FABLE_5_2` are Claude Code environment variables that override a model's region on Google Cloud's Agent Platform, and each arrived in a different release. The Claude Opus 5.5 variable was added in v2.1.280, the Claude Sonnet 5.5 variable in v2.1.284, the Claude Haiku 5.5 variable in v2.1.293, and the Claude Fable 5.2 variable in v2.1.321.